Dele, a backend engineer for an events venue, has a function that returns "The time in San Francisco, CA is 12:32 PM." Claude asked for that lookup alongside a weather lookup, and Dele wants to hand each answer back so it is tied to the right request.

The Claude Messages API does this with a `tool_result` block. A tool request from Claude arrives as a `tool_use` block that has an `id`. The answer has three fields: `"type"` set to `"tool_result"`, `"tool_use_id"` set to that block's `id`, and `"content"` holding what the tool produced. In Python with the Anthropic SDK, where `tool_call` is the `tool_use` block being answered:

```python
{
    "type": "tool_result",
    "tool_use_id": tool_call.id,
    "content": "The time in San Francisco, CA is 12:32 PM.",
}
```

Dele makes one such block per `tool_use` block and places them together in one user message.